**We're putting a group into a brand-new Claude for Government organization, and they haven't yet imported from Claude for Government Web. Anything I should verify?**

Yes. Confirm that the import is enabled in the new organization. When the people in a newly added organization still need to import from Claude for Government Web, the tenant administrator should check this as part of getting the organization ready, before people start using it.

Treat it as one item on the setup list for a new organization. The others are adding a routing rule on the Identity and access page, giving the organization seats on the Seats page, and optionally setting a spend cap on the Billing page.